**Briefing: response fields in two Zoom reports**

The REST API Reports reference in the partner-built Zoom plugin (anthropics/knowledge-work-plugins on GitHub) shows example responses for two Zoom reports. Both examples contain sample values, and they show which fields a developer parses. Viewing either report requires the `report:read` scope, according to the reference.

**Daily Usage Report.** The example response wraps its data in an array called `dates`. An entry describes one date through five fields:

- `date`, shown as "2024-01-15"
- `new_users`, shown as 5
- `meetings`, shown as 25
- `participants`, shown as 150
- `meeting_minutes`, shown as 3600

**Meeting Participants Report.** Its example response uses an array called `participants`. An entry describes one participant through six fields:

- `id`, shown as "user_id"
- `name`, shown as "User Name"
- `user_email`, shown as "user@example.com"
- `join_time`, shown as "2024-01-15T10:00:00Z"
- `leave_time`, shown as "2024-01-15T11:00:00Z"
- `duration`, shown as 3600

The word `participants` plays a different role in each example. In the Daily Usage Report it is a numeric field inside an entry of the `dates` array, whereas in the Meeting Participants Report it names the top-level array that holds one object per participant. The sample number 3600 also appears in both examples, once as `meeting_minutes` for a date and once as `duration` for a participant.